**Never designed a ticket taxonomy before. What might a starting set of categories for a Claude router look like?**

For ticket routing with Claude, you define user intent categories, labels for what the customer wants. One example set has twelve: technical issue, account management, product information, user guidance, feedback, order-related, service request, security concerns, compliance and legal, emergency support, training and education, and integration and API.

Each one divides into subcategories. Account management covers password reset, account access issues, billing inquiries and subscription changes. Technical issue covers hardware problem, software bug, compatibility issue and performance problem. Emergency support includes critical system failures, urgent security issues and time-sensitive problems. These are examples to draw from when defining your own list.